While specifying a video feature for a language-lesson iOS app, a product manager asks her engineer two questions: what tells one lesson's call apart from another, and where does the name shown for each participant come from? She had assumed both were copied from a Zoom dashboard.

The Zoom plugin's Video SDK iOS reference (the plugin is partner-built and sits in Anthropic's knowledge-work-plugins repository) marks both as runtime values that originate in the app:

- `VIDEO_SDK_SESSION_NAME` holds the session/topic identifier, and it is generated by the application workflow.
- `VIDEO_SDK_USER_NAME` holds the session display name, and it is derived from the app identity or profile.

Her specification therefore has the app's own workflow produce the identifier for each lesson's session, and takes the display name from the user's profile in the app.